Getting a fresh review and getting a fix pushed are separate requests that belong to separate Claude integrations. For a new review of a pull request in the managed Code Review service, comment `@claude review`. To have Claude resolve a particular review comment and push the change, the author or a reviewer mentions `@claude` on that comment, a loop that runs through the claude-code-action. Afterwards, what was asked and what was changed both appear in the PR thread.